**Finding out why a token was rejected with `401`**

A service switches from the server API key to an identity provider token and gets `401` from your self-hosted Claude Managed Agents server. That status means the token failed a check. To learn the reason, search the server log for a line containing `oidc token`. With single sign-on configured, every route that accepts the server API key also takes OIDC tokens, sent in the header `Authorization: Bearer <token>`.